**Update Bundle Repositories and repositories granted twice**

Sending only `repositories`, the write access list, to Update Bundle Repositories may not end a repository's access. In claude.ai, a person can give one repository both write and read-only access in a Claude Tag Bundle. Reads show such a repository under write access only, and after it's removed from that list alone, it appears in `read_only_repositories`. Send both lists without the repository to take away both kinds of access. The Claude Tag API is a beta restricted to Claude Enterprise organizations.